**Q: Before I run the performance-report skill from Anthropic's Marketing plugin, I want to have everything ready. My understanding is that the comparison period and the audience are optional. Correct?**

Yes, those two are the ones marked optional. The skill, which lives in the knowledge-work-plugins GitHub repository, lists five inputs in total. The first three are the report type, the time period (last week, last month, last quarter or a custom date range) and the data source. Fourth comes the optional comparison period, either the prior period or year-over-year, which supplies trend context. The fifth is the optional stakeholder audience, meaning who will read the report, which separates an executive summary style from a detailed analyst view.